# Questions about everyday actions in Canopy

Canopy is the JIRA-like app that `prompts/canopy/BUILD_PLAN.md`, in Anthropic's archived repository anthropics/riv2025-long-horizon-coding-agent-demo, asks a coding agent to build. The answers describe what that plan specifies.

**How is an issue created?** Through a modal or an inline quick create. The global shortcut C also creates one, as long as the user is not in an input.

**What separates cloning from moving?** A clone is a duplicate with a new key. A move puts the issue in another project and updates its key prefix.

**How are issues related to each other?** Linking is parent-child, either epic-story or story-subtask. Issues can also be edited, watched for changes, and shared by copying a link.

**Can several issues be changed together?** Yes. After multi-selecting, a user can change assignee, change priority, add or remove labels, move the issues to a sprint, or delete them.

**Is there an alternative to deletion?** Deleting an issue needs confirmation and comes with an option to archive instead. For projects, the settings "danger zone" offers a reversible archive next to a delete that is irreversible and must be confirmed. Its third action exports project data as JSON.

**What is the quickest way to Settings?** Typing G then S. The same pattern reaches the Board (G then B), the Backlog (G then L) and the Roadmap (G then R).

**Which other shortcuts are global?** Cmd+K starts search, Cmd+[ toggles the sidebar and / focuses the filter input. The ? key displays the shortcuts reference in a modal.